Five minutes is the default period for which Claude Code keeps the credential printed by an `apiKeyHelper`, the command it runs to obtain an LLM gateway credential. Once that period has passed, the command is run again. A different period is expressed in milliseconds, so 15 minutes is `900000`. The variable that takes this number is `CLAUDE_CODE_API_KEY_HELPER_TTL_MS`, written as `CLAUDE_CODE_API_KEY_HELPER_TTL_MS=900000`.